"It just quit, and I want it to try again," says the developer of a vinyl-record grading tool. One job ended before its work was done, and her instinct is to keep iterating on the same object until it recovers.

Her tool uses the Claude SDK tool runner (beta), which executes tools and loops on her behalf. On models later than Claude 5.5, a response that doesn't match its schema, which is rare, can stop with `schema_enforcement_failed`. At that stop reason the runner leaves its loop, unless her code changes the messages during that same turn. If she has set a JSON output format, a parse error can be raised instead.

To retry, she starts a new runner and gives it messages that leave out the failed turn. Her code needs two triggers for this: the stop reason on the final message and the parse error.